**Making a Slack channel inherit a Claude Tag setting**

When a Slack channel stores its own value for a Claude Tag setting and should inherit that setting instead, send the setting as null. Null clears the stored value. Leaving the setting out does not have that effect, because omitted settings keep whatever the channel already had. Both rules come from the partial-update behavior of the Claude API's beta Update Slack Channel endpoint, `POST /v1/organizations/claude_tag/slack_channels/{id}`.